**Oversized screenshots and spreadsheet-heavy requests**

A Claude API workflow receives full-resolution screenshots alongside PDF reports packed with tables. The screenshots can be shrunk until they carry just the detail the task depends on, which is image downscaling. The reports, from which the workflow pulls figures and calculates averages, suit the Files API plus code execution. A task that involved no extraction and no calculation would gain nothing from that second lever, because running the sandbox would only increase token use.